**Q: I'm new to these money assistants. With Rocket Money's Rowan, do I just text it a normal sentence and it handles the task for me?**

Yes, that is how Rocket Money describes it. Rowan is the company's Claude-based financial assistant, and users ask it questions in plain language: how much they spent on something, whether it can negotiate a bill, whether it can cancel a subscription. Rowan then goes and does the work. Aaron Dignan, Rocket Money's VP of Product & AI, also told Anthropic that the company was about to roll out free-trial tracking. With that feature, Rowan reads the user's Gmail, notices that a trial has started, and sends a text the day before it renews so the user can decide whether to keep it.